**Do old wait calls have to be deleted from the history?**

They can stay. A Claude Messages API conversation that is being converted from async calls to ordinary calls may keep its earlier wait calls and their results in `messages`, even once the wait tool is gone from `tools`. The wait tool is removed only if the particular fix calls for it. In that case the pieces to delete alongside it are the mid-conversation tool changes that refer to it: any `tool_addition` or `tool_removal` block.